**Q: Am I right that the Pursuit plugin for Claude also has tools for products, filters and inviting users, and not only search?**

Yes. Among the 24 tools in Pursuit's Claude marketplace listing are three product tools: create-product, list-products and update-product. Five are filter tools: list-filter-options, list-persona-filter, manage-persona-filter, list-authority-level-filter and manage-authority-level-filter. The persona filter and the authority-level filter each have one "list" tool and one "manage" tool. There is also a tool named invite-user. Pursuit is aimed at sellers and go-to-market teams that sell to the public sector, and its listing gives these tool names without further detail on how each one works.